**Q: A coworker told me I don't have to add chatbot scopes manually for a Zoom bot. Is that actually true?**

Your coworker is right, on one condition: Team Chat Subscription must be enabled on the app. That is the setting where you configure the bot's slash command and webhook endpoint. According to the Team Chat environment setup guide in the Zoom plugin for Claude (in the anthropics/knowledge-work-plugins repository), enabling it automatically adds the three Chatbot API scopes:

- `imchat:bot` provides basic chatbot functionality.
- `team_chat:read:list_user_channels:admin` lists channels.
- `team_chat:read:list_members:admin` lists members.

The automatic behavior applies to the Chatbot API. For the user-level Team Chat API, the guide has you add scopes such as `chat_message:write` yourself on the **Scopes** page.